**One of the levers in my Claude cost plan turns out not to be available on Foundry, where we deploy. Do I rank it anyway for completeness?**

No. Drop it before sizing and list it under "skipped" with the availability reason. A lever that cannot ship on your platform isn't worth ranking. Check the rest of the list the same way, because availability on the first-party Claude API cannot be assumed to carry over to Bedrock, Vertex, Foundry, Claude Platform on AWS, or Claude Models on Google Cloud (Anthropic managed). Per-platform feature support also changes across releases, so confirm it against current availability information instead of memory. Only the levers that pass this check get a savings ceiling and a place on the shortlist.